`automatic3pImport` is a setting inside the `claudeAiImport` value of a Claude Desktop profile. If you use the Enterprise Admin Console and are preparing a temporary profile with `bootstrapEnabled` set to `false` for a bootstrap outage, remove `automatic3pImport`, even if the profile had it before the outage. On Windows, remove it from the registry as well. If the setting stays on, the app can repeat the automatic import, and scheduled tasks that users deleted can return and run.